**Where the plugin scan looks and what it compares against**

Finding changed external entries takes a marketplace file and a ref to compare it with. For the file, Anthropic's plugin scanning action uses `.claude-plugin/marketplace.json` unless told otherwise. For the comparison, its default is the base of the pull request, the `before` commit of a push, or `origin/main`. These defaults belong to the `marketplace-path` and `base-ref` inputs, respectively, of `scan-plugins` in anthropics/claude-plugins-community.